The troubleshooting notes for the Electron Meeting SDK in the Zoom plugin for Claude observe that multiple module docs include "not supported" notes. Whether such a note applies depends on the platform, the account or the meeting context. For that reason the plugin recommends gating feature use with runtime capability checks and failing gracefully. It lists the issue under the heading "Feature availability caveats".